**Q: The deprecation warning about `coworkTabEnabled` disappeared from Claude Desktop, so I assume the setting is staying. Can we keep using it?**

No, only the warning went away. For third-party deployments, which use the organization's own model provider, Claude Desktop v5.11492.0 (2026-11-12) removed the in-app deprecation warning about `coworkTabEnabled`, `chatTabEnabled` and `chatAdvancedFileAnalysisEnabled`. The cutoff stayed in place: from version 4.16336.0 on, the app stops reading all three settings at 12:00 PM PT on December 17, 2026.

Devices that haven't updated may look different. Versions 4.16336.0 to 5.1231.2 can still show the warning from November 17, 2026.